**A gateway that adds a second version name**

Every outgoing call from a landscaping company's quote assistant passes through an internal gateway, which was set up long ago to append `mcp-client-2025-11-20`. When the application team adds `mcp-client-2026-11-21` in its own code, all requests begin failing with a 400 error.

Both names belong to the MCP connector (beta), the Claude API feature that reaches remote Model Context Protocol (MCP) servers from the Messages API. Its beta headers all start with `mcp-client`, and each one switches on a different version of the connector. They are alternatives, so a request should carry a single one, picked from those that the platform in use accepts. Combining `mcp-client-2026-11-21` with any other `mcp-client` header returns a 400.

The fix is to remove the gateway's addition so that the final header reads:

```
anthropic-beta: mcp-client-2026-11-21
```

Beta names for other features can still go alongside it.